Priya maintains an SDK for the Model Context Protocol (MCP) and keeps her own spreadsheet of things agreed in meetings, because she is never sure which conversations produced a binding outcome or who signed off on them. She wants to know whether anyone in the project is fixing this.

The MCP Governance Working Group, the group that stewards MCP's governance processes and community values, has a work item for it. Its charter lists "Decision-recording convention: what is decided, who ratifies, where" among its active work items. The item's status is Planning, its target date is 2027-01-31, and its champion is Sarah Novotny, the group's interim Lead. The work covers how decisions are recorded across meeting notes, GitHub Discussions and the SEP record, where a SEP is the proposal through which MCP protocol changes go. Priya can raise her examples in the `#governance-wg` Discord channel.